**Making client credentials support discoverable on an MCP server**

An MCP (Model Context Protocol) server that accepts tokens from automated clients can make that support discoverable. Doing so is recommended but not required, unlike validating tokens and checking scopes, which the server must do. To announce support, the server adds the key `io.modelcontextprotocol/oauth-client-credentials` with the value `{}` to the `extensions` object inside `capabilities`, in the result it returns for `server/discover`:

```jsonc
"result": {
  // Other fields...
  "capabilities": {
    "extensions": {
      "io.modelcontextprotocol/oauth-client-credentials": {},
    },
  },
}
```